**I switched off the server-side check for auto mode outside my project. I assume a cloned repo's settings file can still flip it back on, since project settings get applied too. Is that right?**

No, not from Claude Code 2.1.319 onward. That release changed auto mode so that neither a project's settings files nor a plugin can switch the server-side check back on once you have switched it off outside the project. The condition matters: the protection applies when your choice to disable the check was made outside the project. In that case, opening a repository with its own settings files, or installing a plugin, leaves the check off.